**Occasional, noncommercial sharing of GPLv3 object code**

Someone who received GPL-covered object code with a written offer for its Corresponding Source under subsection 6(b) may hand on individual copies together with a copy of that offer. Corresponding Source means the code needed to build, install, run and modify the work. The route is closed to anyone who did not receive such an offer, and it may be used only on an occasional, noncommercial basis. It is option 6(c) of the GNU General Public License v3.0, the license that Anthropic's anthropics/skills repository lists for FFmpeg 7.0.2 in its third-party notices.